**First request to sanity-check a new Compliance Access Key**

*Just got my key. What's a simple call, and what comes back?*

Try the Compliance API's List organizations endpoint, which returns every organization the key covers. It needs the `read:compliance_org_data` scope.

```bash
curl --fail-with-body -sS \
  "https://api.anthropic.com/v1/compliance/organizations" \
  -H "x-api-key: $ANTHROPIC_COMPLIANCE_ACCESS_KEY" \
  -H "anthropic-version: 2026-10-21"
```

The response holds a `data` array sorted by `created_at` ascending, so the oldest organization comes first. Each record has four fields: `uuid`, `name`, `created_at`, and `organization_type`. Alongside `data` you get `has_more` and `next_page`. When `has_more` is `true`, send the `next_page` token back unchanged as the `page` query parameter to fetch the following page.